**If I want a chart in Claude Sheets, I assume I have to copy the data out to some other tool and build it there?**

No, you can get the chart inside the sheet itself. Claude Sheets, the spreadsheet feature in which Claude builds working sheets from a chat request, includes custom visuals: you describe the chart you want, and it appears right on the spreadsheet grid. Someone keeping a budget in Claude Sheets, for example, could describe a chart of that budget and have it placed on the grid. Anthropic named custom visuals as one of the newly usable features in its announcement that Claude Sheets was generally available.